Joining a session with the Zoom Video SDK UI Toolkit takes a JWT, a name for the session and a name for the user, supplied as `videoSDKJWT`, `sessionName` and `userName`, all of them required. A passcode can be added with the optional `sessionPasscode`, and an idle timeout with the optional `sessionIdleTimeoutMins`. Debug mode, web endpoint and language can be set as well. The ui-toolkit skill of the partner-built Zoom plugin calls this the session configuration.

```javascript
uitoolkit.joinSession(document.getElementById('sessionContainer'), {
  videoSDKJWT: 'your_jwt',
  sessionName: 'my-session',
  userName: 'User',
  features: ['video', 'audio', 'chat']
});
```